The design system of a grant-writing assistant had two tickets open: one component for logging in through Claude, and a separate one for connecting a Claude organization for billing. One component is enough. In Claude Platform OAuth, the sign-in button and the Linked billing button share the same design, and Anthropic's sample HTML for the two changes only the `href` and the words.

| Button | Sample `href` | Sample words |
|---|---|---|
| Sign-in | `/auth/claude` | Sign in with Claude |
| Linked billing | `/claude/billing/link` | Link your Claude organization |

The `<a class="claude-button">` element and the inline logo stay identical, and both samples need the Claude button CSS, so the component can take just a link and a label. Claude Platform OAuth is a Beta Service that can change during the beta and might not be suitable for production use.